A restriction with an end date on a Claude Platform user profile doesn't require you to stop serving that end customer. A restriction is an enforcement action in which Anthropic limits how it serves the customer until the action ends. One that has an end date might cover only some models. The date appears in the action's `expires_at` field within `enforcement_actions`, and that field is `null` when there is no end date.